**Q: I'm iterating over Message Batches API results with the Anthropic Java SDK. How do I dig out the text Claude wrote, and where is the reason when a request fails?**

Start from `response.result()`, where `response` is a `MessageBatchIndividualResponse`, the result for one request. A succeeded result carries a message whose `content()` holds blocks. Loop over them and use `block.text().ifPresent(...)`, then call `text.text()` for the text itself. For an errored result, the detail is at `failed.error().error()`.

```java
String id = response.customId();
response.result().succeeded().ifPresent(ok ->
    ok.message().content().forEach(block ->
        block.text().ifPresent(text -> System.out.println(id + ": " + text.text()))));
response.result().errored().ifPresent(failed ->
    System.out.println(id + ": " + failed.error().error()));
```

The doubled `error().error()` is not a typo. Both calls belong in the chain.